**A teammate just posted a bug in our Slack channel. I assume I have to open Claude Code separately and paste in the details?**

Copying the details over isn't needed with the Claude Code and Slack integration, which Anthropic introduced on December 8, 2025, in beta as a research preview. When a bug report appears or a teammate needs a code fix, you can tag Claude in Slack, and a Claude Code session is spun up automatically. That session uses the surrounding context from Slack, so the discussion around the bug goes into the coding work without you starting the session yourself.